# Design note: how the Outcomes grader is built, and what that means for your rubric

Outcomes is a Claude Managed Agents beta feature in which a grader agent checks a writer agent's artifact against a rubric. Three properties of the grader shape how a rubric should be written.

**It is isolated and stateless.** A new grader is started after every writer turn, and the writer's reasoning is hidden from it. It judges the artifact by rereading it against the rubric, then passes it or lists the gaps per criterion. Revision and regrading continue up to the cap you choose.

**It shares the writer's model and tools.** Whatever the writer can use, the grader can use. The Claude Cookbook Outcomes guide (May 3, 2026) equips its writer in Python like this, and has it save to `/mnt/session/outputs/brief.md`:

```python
tools=[
    {
        "type": "agent_toolset_20260401",
        "configs": [
            {"name": "web_search"},
            {"name": "web_fetch"},
            {"name": "read"},
            {"name": "write"},
        ],
    }
]
```

The grader therefore has `web_search`, `web_fetch`, `read` and `write` too. A rubric should define the goal and the acceptable proof, and leave the method to the grader. Naming a particular command is risky: where it's unavailable, the check is skipped with no visible failure.

**Its explanation is the only feedback channel.** On any failed criterion, the grader's explanation passes straight to the writer, which has nothing else to revise from. Specify the format in the rubric: one scoreboard line first, then one bullet for each failure, stating the problem and the fix.